**We already set up the Microsoft 365 connector for Claude Desktop. Doesn't that mean we have Claude in Excel and Word too?**

It doesn't, because in Claude for Government those are two separate features with similar names. The Microsoft 365 connector lets Claude Desktop read your agency's Outlook, OneDrive, SharePoint, and Teams content, and it has its own setup. Claude for Microsoft 365, which is in early access in Claude for Government, is an Office add-in that puts Claude in a pane beside an open Excel workbook, Word document, or PowerPoint presentation. To get the pane, a Microsoft 365 administrator has to deploy the add-in's manifest from the Microsoft 365 admin center, whatever the state of your connector.